**Q: I'm new to this. If I work through Decision Tree Navigation in the bio-research plugin, what order do things happen in?**

The workflow of Decision Tree Navigation, a skill in Anthropic's bio-research plugin, runs in three phases. Phase 1, "Map Your Decision Tree," lays out the project's intended path and the places where it might branch. Phase 2, "Establish Your Rhythm," sets a schedule for switching between levels, from hands-on work (Level 1) and strategic evaluation (Level 2) up to field and career review. Phase 3, "Decision Points," is applied at each major branch point, where you decide whether to troubleshoot further or pursue an alternative.